Message threads are a Claude API feature that Anthropic announced in public beta on November 2, 2026. A thread lets a client send only the new messages on each turn after the first request. Anthropic says that long conversations and agent loops send smaller requests as a result, and that they get a lower time to first token, which is the wait between sending a request and receiving the first piece of the response.